To understand production applications, Anthropic was drawing on testing and evaluation data from a customer that builds coding agents with Claude. The two companies were also working together on real-world reliability metrics, long-context optimization, patterns for multi-agent orchestration and benchmarking of production performance. That customer was Emergent, and the collaboration was under way when Anthropic's case study of it was written.